`change.md` provides the short description shown for a non-baseline variant (a changed version of the Claude app) in the claude-api skill's eval report. The report builder takes the file's first line that is not a heading and displays it as the variant's one-line description. That makes it the right place for a readable name, since the directory must keep the form `v<N>`. In this example `v1/change.md`, the line under the heading becomes the description:

```markdown
# Change
Better prompt for stock price questions
```